Context analysis is the fourth step of the `/fact-check` command in the research agent of Anthropic's claude-agent-sdk-demos repository. It puts three questions to Claude: "Is the claim missing important context?", "Is it outdated information presented as current?" and "Are there caveats being omitted?" The step comes after each component of the claim has received its verdict and before the sources are rated for quality.